**Tool access setting in Claude**

Tool access controls how connectors, which link Claude to outside apps and services, load in a conversation. To find it, click the "+" button in the lower left corner of the chat or type "/", hover over "Connectors," and then over "Tool access" to pick a mode. Auto is the default and works well for most users. Anyone with 10 or more connectors active should consider switching to On demand, which gives conversations more room.